**Q: I assumed the Claude skill usage numbers were live, but asking for a very recent date gave me an error, and a figure I saved last week has since shifted slightly. Is something broken?**

Both are expected. Data from `GET /v1/organizations/analytics/skills`, the Claude API's beta Get Skill Usage endpoint for Claude Enterprise organizations (`read:analytics` scope required), is typically available with a 1-day lag. The lag varies by query. When a date is too recent, the error names the latest available day, so you can retry with that day.

Published figures can also move: they may be revised by a few percent over the following days. If you store results, fetching recent days again later picks up those revisions.